Two branches of a camera-rental business share one C# library that suggests lens kits. One branch calls a recent Claude model and the other a model from before 4.6. The developer wants a single "reason about it first" option and finds that one setting does not suit both.

The Anthropic C# SDK enables thinking in two ways, split by model generation. For Claude 4.6+ models, the recommended mode is `ThinkingConfigAdaptive`, with which Claude dynamically decides when and how much to think. Older models use `ThinkingConfigEnabled` with a token budget. `BudgetTokens` has a minimum of 1024 and must be less than `MaxTokens`:

```csharp
MaxTokens = 16000,
Thinking = new ThinkingConfigEnabled { BudgetTokens = 2048 },
```

The library picks the class by model. The budget form is deprecated on Opus 4.6 and Sonnet 4.6, and it returns a 400 on Fable / Mythos 5/5.1/5.2, Opus 4.7+ and Sonnet 5+.